Teaching AI Fluency, the Claude Academy course for educators, is copyright 2025 Rick Dakan, Joseph Feller, and Anthropic. It is released under the CC BY-NC-SA 4.0 license. The work was supported in part by the Higher Education Authority (Ireland) through the National Forum for the Enhancement of Teaching and Learning.